Sending an email, adding a calendar block and changing a HubSpot deal stage are three actions that Claude is barred from taking on its own when building a call list with Anthropic's Small Business plugin. Follow-up messages reach the owner as drafts to approve. Calendar time appears as a proposed list and waits for a yes. Deal stages are not changed automatically. The `call-list` skill names these limits its approval gates.